A wedding-venue group is building a small status page for one department head, who cares about code `CC-4410` and nothing else. The current script pulls the whole organization's Claude cost report and discards every line that doesn't match.

The discarding can happen in the request. The Usage and Cost Analytics API accepts a project filter or a project tag filter, and adding one returns only the rows for that claude.ai project or that code. A project tag is a label on a project, made of a key such as `cost_code` and a value such as `CC-4410`. The dates and the rest of the request stay as they were.

Filtering doesn't stretch the time range: the request can cover up to 31 days. Reporting by project and by project tag is in beta, and only Claude Enterprise organizations with access to project tags can use it.